**Adding a dark theme, from the first keystroke**

Users of Noor's recipe app keep asking for a darker look at night. She wants Claude Code to work out the approach before writing anything, and she needs the exact starting steps.

Plan Mode, where Claude researches and proposes a plan without editing source files, is the fit. Noor opens her project's root directory and starts Claude Code:

```
claude
```

She presses Shift + Tab until the status bar shows plan mode on, then enters a descriptive prompt:

```
My app needs a dark mode implemented across the entire app. Can you create a toggle switch on the header that allows a user to toggle between light mode and dark mode? I need you to find a good contrast color that works based on my existing light theme.
```

Claude then plans the work for her review.